Front-desk staff at a coworking space only need Claude to look up meeting-room bookings, but the one key within reach is the building system's master key, which can also cancel memberships.

That key is a poor choice for a Claude Tag Bundle credential, the stored secret that lets Claude call an outside service from Slack. Such a credential starts out wide: Claude can use it with every HTTP method, and on every path of the hosts in `allowed_hosts`. Sending path prefixes narrows the paths; without them the response shows `"path_prefixes": []`. The audience is wide too, since any person who can work with Claude where the Bundle is attached can have Claude use the credential.

The developer should obtain a secret limited to the booking lookups and send path prefixes when adding it through the Claude Tag API, which is in beta for Claude Enterprise organizations only.